**Q: For Google sign-in to Vertex AI in the Claude Office add-ins, I assumed Anthropic owns the OAuth client and holds its secret. Is that how it works?**

A: No. The Google OAuth client is one your organization created during setup, and Anthropic does not have its `client_secret`. The secret is provisioned into the add-in's configuration on each user's machine, and it is sent only to `oauth2.googleapis.com` during token exchange.

Redeeming the one-time authorization code for an access token requires that `client_secret`. So although Google redirects the browser to `pivot.claude.ai/auth/callback` with the code in the URL, that code can't be turned into a token on its own. The user pastes the value back into the add-in in Office, and the add-in makes the exchange with Google.